# How to test Auto mode checks through an LLM gateway in Claude Desktop

This procedure shows whether your gateway passes along the model provider's safety review of Claude's actions in Auto mode.

**Choose the device.** **Server-side Auto mode checks**, the setting that makes sessions request the provider's review, must be on. Current versions of Claude Desktop have it on by default. If it's off, enable it for one test device that isn't signed in to an Enterprise Admin Console organization, since the console can't restrict the setting to a group. With a profile or bootstrap server, change only that device's profile or the response for its user.

1. Write down the current time in UTC.
2. Start a new Code session on the device itself rather than on an SSH host. Pick a model that supports Auto mode and set the permission mode to **Auto**. If that row is absent or reads `Disabled by your organization`, confirm that `autoModeEnabled` isn't `false` and that the device's Claude Code managed settings don't set `disableAutoMode`.
3. Request something Auto mode reviews, such as fetching a web page or creating a file outside the project folder. Select **Continue** if a card offers it, because the session may record its result only after your answer. Carry on even if the action or turn fails.
4. Right away, open **Help > Troubleshooting > Generate Diagnostic Report** and choose **Export to file**.
5. In the saved `.zip`, open `cli-diagnostics-log.txt` and locate lines whose `event` is `cli_api_auto_mode_server_check`. All sessions on the device share this log, so disregard any line whose `timestamp` isn't later than the time you wrote down.